A solar-panel installer has a C# quoting tool and a Go scheduler, both adding `X-Api-Key` by hand for a gateway. Their containers also define `ANTHROPIC_API_KEY`, and the gateway now sees a credential in `Authorization` too.

On the Anthropic SDK releases for API version `2026-10-21`, a key found in the environment is sent as `Authorization: Bearer <key>`, so it has to be switched off explicitly. In C#, null values for `ApiKey` and `AuthToken` hold back credentials from `ANTHROPIC_API_KEY` and `ANTHROPIC_AUTH_TOKEN`:

```csharp
AnthropicClient client = new(
    new ClientOptions
    {
        ApiKey = null,
        AuthToken = null,
        ExtraHeaders = new Dictionary<string, string> { ["X-Api-Key"] = apiKey },
    }
);
```

In Go, `option.WithHeaderDel` stops a key found in `ANTHROPIC_API_KEY` from going out alongside the hand-set header:

```go
client := anthropic.NewClient(
	option.WithHeader("X-Api-Key", apiKey),
	option.WithHeaderDel("Authorization"),
)
```